Swapping internal server names for placeholders and letting the question through was the plan at a web hosting company. The developer wrote a function that returns a cleaned copy of each Claude prompt, then found no place to put it in the response.

With Inference hooks, the Claude Enterprise feature that sends governed prompts to the organization's AI security server before inference, verdicts are allow or deny. Rewriting or redacting a prompt is not supported.

The workable design leaves the fix to the user. A prompt with no server names gets `{"action": "allow"}`. Otherwise the server denies it and explains what to remove in the verdict's `deny_reason` field. The user sees that reason followed by the standing message administrators configure, and then removes the names from what the app sends next.